Picture a platform team choosing how to watch Claude Code usage. Its members have looked at the Claude Console's basic Analytics dashboard and want finer detail for a dashboard of their own. They have also considered the OpenTelemetry integration and would rather avoid its complexity. Between those two lies an Admin API endpoint returning daily aggregated metrics, `/v1/organizations/usage_report/claude_code`, known as the Claude Code Analytics API.